A newly hired executive director, whose organization has just been verified as a nonprofit by Anthropic's process, wonders whether staff must find and install something before Claude can help with charity work. The Claude for Nonprofits plugin comes pre-installed for every verified nonprofit, so that step is already done. The plugin is a set of skills and integrations that Anthropic built with about 30 nonprofits in its design partner circle. It contains 14 skills across four areas: knowing your organization, marketing, your team, and fundraising. The director starts by giving Claude the organization's context, and after that the staff can use the ready-made skills for marketing, hiring, fundraising and donor relations.